**`claude_plugin_version_created`**

`claude_plugin_version_created` is the Compliance API activity type that Anthropic records when a plugin gains a new version. `plugin_id` identifies the plugin, `plugin_version_id` identifies the new version, and the activity also carries a `marketplace_id`. The boolean `is_initial_version` says whether this version also created the plugin, meaning it is the first version. `origin` tells how the version came to exist: `library_publish`, `marketplace_sync`, `unspecified` or `upload`. To list only these activities:

```
GET /v1/compliance/activities?activity_types[]=claude_plugin_version_created
```